Who may approve, up to what threshold, whom they escalate to, and through which channel: these four pieces of information make up the columns of a contract escalation matrix in Anthropic's commercial-legal plugin. A sample with paralegal, counsel and GC rows shows the shape, but each team's actual thresholds are read from its own practice profile. The skill that expects this layout is escalation-flagger, found in the anthropics/claude-for-legal repository on GitHub.